Before a new matter is opened in the employment-legal plugin of Anthropic's claude-for-legal repository, Claude is told to look in both `matters/<slug>/` and `matters/_archived/<slug>/` and, if the name is taken, to ask the user to pick another. An archived matter that shares its name with an active one is kept under `_archived/<slug>/`. The name in question, written in lowercase with hyphens (for example `zenith-renewal`), is the slug passed to `/employment-legal:matter-workspace new <slug>`.